**Moving a loop with context edits onto server-held conversations**

Before adding `"thread": {"type": "create"}` to an existing agent loop on the Claude Messages API, review its context editing settings. The message threads beta (header `message-threads-2026-08-12`) doesn't support context editing in general, so the loop must either drop those edits or keep sending full conversations with no thread. One configuration may stay in place, namely `keep: "all"` on `clear_thinking_20251015`.